**The `assistant_response` event in Cowork**

`assistant_response` is the OpenTelemetry event that Cowork logs when the model completes a response that includes text output. It requires Claude desktop app version 1.17377 or later, and Cowork monitoring itself is for Team and Enterprise plans. On top of the standard attributes, the event has `event.timestamp`, `event.sequence`, `model` (the model that produced the response), `request_id` (the API request identifier), `response_length` and `response`. A `tool_use_id` is present when Claude sent the text by calling a message tool.